From May 22, 2025 at 9am ET through June 4, 2025 at 9am ET, people with a Claude.ai account could earn chances at a prize by referring newcomers, and nobody had to buy anything in order to take part or to be chosen as a winner. Anthropic, PBC ran this referral promotion under the name Claude 4 Invite Sweepstakes.